**`BetaFallbackState` scope**

`BetaFallbackState` belongs to the Claude SDKs' client-side fallback middleware, a beta feature that retries refused requests on a list of fallback entries. Because all requests that share a state start at the entry it recorded, its scope decides which requests change models as a group. Create one for each conversation. A wider scope is also fine when the requests in it should move together. In Go, the state is built once and attached to each request with an option:

```go
state := &betafallback.BetaFallbackState{}
opt := betafallback.WithBetaFallbackState(state)
```